Searching Anthropic's list of model-specific prompting guides for a title with "Mythos" in it turns up nothing, because each Mythos version shares a guide with the Fable model of the same number. A team on Claude Mythos 5.1 reads the Claude Fable 5.1 guide. One on Claude Mythos 5 reads the Claude Fable 5 guide, and one on Claude Mythos 5.2 reads the guide titled "Prompting Claude Fable 5.2."